At a trade magazine, the publisher and the technical lead, Joaquín, disagree about whether their articles should take part in Google Search's generative AI features. Neither of them is sure what currently applies to the site, and the publisher wants any choice to be one she can undo.

Joaquín turns to `aio-inclusion-control-review`, a skill in the Automations.app AEO & AI Overview Optimizer plugin. It maps a site's intended participation in Google Search generative AI features to property-level inclusion evidence, inheritance and risks, and to a decision that is both reversible and owner-reviewed. The starting point is the intention, so the two first state how they want the site to participate. The end point is a decision that the owner reviews, which keeps the publisher involved. According to its listing, the plugin provides written guidance only.